The build pipeline at a board-game publisher creates agents on Claude Platform on AWS. Its IAM principal has only managed policies attached. The next agent will draft rule clarifications nightly on its own, and the engineer plans to give it a role borrowed from a sister company's AWS account.

Two parts of that plan need changing. A Managed Agents scheduled deployment (beta) on Claude Platform on AWS creates each session as the IAM role set in the agent's `execution_identity`. Whichever IAM principal sets that role on the agent, here the pipeline's, needs `iam:PassRole` on the role. No managed policy grants `iam:PassRole`, so the engineer has to grant it separately.

The borrowed role is also ruled out, because the role must be in the same AWS account. Both points matter before agent creation, the only time that the role can be set.